**Q: Got the Zoom Video SDK archive for Linux x86_64. How do I unpack it, and where do I work from afterwards?**

Extract it with `tar -xf`, then change into the `zoom-video-sdk-linux_x86_64` directory. The Qt5 dependencies guide in the partner-built Zoom plugin, part of Anthropic's knowledge-work-plugins repository, gives these commands as the first of its four setup steps:

```bash
tar -xf zoom-video-sdk-linux_x86_64.tar.xz
cd zoom-video-sdk-linux_x86_64
```

Setup continues from that directory. The next step copies the bundled Qt5 libraries using the relative paths `samples/qt_libs/Qt/lib/` and `lib/zoom_video_sdk/`, and after that come the unversioned symlinks and the library path.